**One string for paths, records, and settings**

Take `91012d09-e48b-438e-a489-1bebfd8fa6f9`, the identifier of an organization named Acme Engineering. In the Claude Compliance API, that string fills `{org_uuid}` in per-organization paths, matches `organization_uuid` on Activity Feed, chat, project, and session records, and equals `organization_id` in the Effective organization settings response. It needs no prefix in any of them. The string is the organization's canonical identifier, the `uuid` field returned by List organizations.